The Center of Excellence for AI at Cox Communications was created in 2024 and is led by Eric Pace, the company's Head of AI. Cox president Mark Greatrex said in Anthropic's June 25, 2026 Q&A that he asked for three things from it. The first was AI to accelerate profitable revenue growth, which he called the company's number one priority. The second was AI to step-change customer experience, and the third was AI to take real cost out of operations.